**`network.deniedResolvedAddresses` in Anthropic Sandbox Runtime (srt)**

`network.deniedResolvedAddresses` holds extra IP addresses or CIDR ranges that allowed hostnames must not resolve to. Entries may be IPv4 or IPv6, are written unbracketed, and apply to any port. srt does not deny private-use space by default, because allow-listing an intranet hostname is legitimate. When allow-listed names must stay out of that space, list it:

```json
["10.0.0.0/8", "172.16.0.0/12", "192.168.0.0/16", "100.64.0.0/10", "fc00::/7"]
```